For an online auction house, a PHP assistant helps sellers draft listings. The developer plans to rebuild the system prompt on every turn so that it always names the current lot.

With the Claude SDK's tool runner (beta), avoid editing anything the runner has already sent. Such an edit can fail for two separate reasons.

The first is message threads. Where threads are available, the runner uses one by default, and on a thread the system prompt, the tools and the fixed parameters can't be edited. Creating the runner without a thread lifts this limit.

The second is preserved thinking. On models with preserved thinking, changing the system prompt, the tools or an earlier message invalidates the thinking blocks after it, and the next request can get a 400 error.

On models that support mid-conversation system messages, the assistant can append a system message after the turn's tool results instead.